How much of a seed catalog company's Claude traffic comes from automated jobs rather than staff? Its developer plans to count requests from background-job keys, which would miss jobs that hold no key.

Grouping by `actor` in Claude Platform's Usage and Cost Analytics API (beta) shows who each request is attributed to, and a service account fills that role in three cases. With a service account key, the linked account is the `actor` and `api_key_id` holds the key's ID. With a Workload Identity Federation token, the `actor` is the service account the token acts as. Token usage from some Claude Managed Agents sessions also goes to a service account, an Anthropic-managed one (`svac_...`) that isn't listed with the accounts the organization creates.

Send `group_by[]=actor&group_by[]=api_key_id` with the `anthropic-beta: analytics-usage-cost-2026-08-24` header. The last two cases show `api_key_id: null`.